Pay, hours, shift information, employer details and the details of the job itself can all be viewed within a Claude chat before a person decides to apply for an hourly position. The tool that brings this information into the conversation is the Snagajob plugin. For the application, the job seeker heads over to Snagajob once they are ready.